Routing the same chat feature to several Claude models means that one instruction path may not fit them all. Code that appends operator text as a `role: "system"` entry in `messages[]` works through the Claude API on models such as Claude Opus 5 or Claude Haiku 5.5, platform permitting. One similarly named model falls outside that group and takes operator instructions in the request's top-level `system` field: Claude Sonnet 5. The router should branch on the model ID so that this model is never sent an in-conversation system entry.